# Worked example: remembering a number across two sessions with the V2 API (TypeScript Agent SDK 0.2.x)

The V2 session API was an experimental interface of the TypeScript Agent SDK. It shipped through Agent SDK 0.2.x and was removed in 0.3.142, so this example runs only on the 0.2 line (`npm install @anthropic-ai/claude-agent-sdk@0.2`). New code uses `query()`.

The goal is to end a conversation and pick it up again from its session ID, the identifier of an earlier interaction. V2 offered this for long-running workflows and for conversations that had to survive an application restart.

```typescript
import {
  unstable_v2_createSession,
  unstable_v2_resumeSession
} from "@anthropic-ai/claude-agent-sdk";

const session = unstable_v2_createSession({ model: "claude-opus-4-7" });
await session.send("Remember this number: 42");

let sessionId: string | undefined;
for await (const msg of session.stream()) {
  sessionId = msg.session_id;
}
session.close();

// Later
await using resumedSession = unstable_v2_resumeSession(sessionId!, {
  model: "claude-opus-4-7"
});
await resumedSession.send("What number did I ask you to remember?");
for await (const msg of resumedSession.stream()) {
  console.log(msg.type);
}
```

The first half has four steps: create the session, send a message, capture the ID while reading the stream, and close. Any received message carries a `session_id` field, so the loop assigns it without checking the message type.

The second half hands the stored ID to `unstable_v2_resumeSession`. That function takes the ID as a `string`, then an options object with a `model` string (additional options are supported), and returns an `SDKSession`. The resumed object is driven like a fresh one, with `send()` to dispatch a message and `stream()` to read the response. Here the follow-up asks `claude-opus-4-7` about a number given in the session that was already closed.